**Q: Can Claude Desktop ask our identity provider for an access token that is only valid for our inference gateway? We may move to Entra ID later, if that matters.**

Yes. Claude Desktop v1.30096.1 (2026-08-13) added the `inferenceGatewayOidc.resource` subfield, a string holding an RFC 8707 resource indicator. The app sends it on gateway sign-in and on token refresh, so that the identity provider (IdP) audience-restricts the access token to the gateway.

Your possible move does matter: leave `resource` unset for Microsoft Entra ID.

In JSON configuration, for non-MDM users or a bootstrap server, the value goes at `inference.credential.oidc.resource`:

```json
{
  "inference": {
    "credential": {
      "oidc": {
        "resource": "<string>"
      }
    }
  }
}
```